**MCP community groups like ui, hosting, search-tools: what type did each get?**

SEP-1302 (created 2025-08-05) suggested sorting these Model Context Protocol (MCP) Community Working Groups into two types. Interest Groups discuss problems, and Working Groups produce deliverables.

- enterprise: Interest Group, with a proposal requested to start
- hosting: Interest Group, with a proposal requested to start
- ui: Interest Group
- model-awareness: Working Group, with a proposal requested to start
- search-tools (tool-filtering): Working Group

So three of the five were asked for a proposal first, while ui and search-tools carried no such note. This was the suggested path at the time; the SEP is Final and does not reflect changes made later.